To begin the day already knowing which meetings are external and which were missing a room or link, have the review happen the night before. Claude can run tasks on a schedule, so the calendar-prep prompt can repeat each evening as a Claude Desktop scheduled task. Leave the computer awake and keep both Chrome and Claude Desktop open, because the work is done through the Claude in Chrome extension.